**Q: My error logger reads `err.response.status_code` and annotates the response as `httpx.Response`. What changes after moving to Anthropic Python SDK v1?**

Only the annotation changes. In v1, these objects are `httpx2` types with exactly the same attributes as before: `APIStatusError.response`, `APIConnectionError.request`, `response.http_response` / `.headers` / `.url` on raw responses, and the `response=` argument that custom `http_client` event hooks receive. Attribute access therefore works as it did.

Update `isinstance` checks and type annotations that name `httpx.Response`, `httpx.Request` or `httpx.Headers` so they name `httpx2`:

```python
import anthropic
import httpx2

def log_failure(err: anthropic.APIStatusError) -> None:
    response: httpx2.Response = err.response
    print(response.status_code, response.headers.get("request-id"))
```